Once a customer has found the test objects in their own bucket, the company serving them on Claude Platform can move on to real traffic under Enterprise Frontier Safeguards. Two rules govern that traffic. Each request carries the customer's user profile ID, with no exceptions, and each request travels through the workspace created for that customer, called the linked workspace.